About 60-70% Meets Expectations, about 15-20% Exceeds Expectations and about 10-15% Below Expectations are the values in the Company Target column against which a manager compares a team's ratings during calibration prep. These approximate ranges come from the template, which places them next to the count and percentage of the team at each rating. They appear in the Rating Distribution table of the calibration template in the `performance-review` skill, part of Anthropic's human-resources plugin.